**Isn't "report the important bugs" clear enough? I have Claude Opus 4.8 both spotting and filtering issues in the same code-review request, and I'd like a short prompt.**

"Important" is a qualitative term, and it leaves the reporting threshold undefined. Claude Opus 4.8 might identify a bug and then withhold it after deciding it falls below your stated bar, so when the model self-filters in a single pass, that bar should be concrete. A precise version still fits in one sentence:

```text
report any bugs that could cause incorrect behavior, a test failure, or a misleading result; only omit nits like pure style or naming preferences.
```

This wording names three kinds of consequence that make a bug reportable, and it limits the omissions to nits such as style and naming.